**My approvers can take a day to answer. Does my process have to stay alive that long?**

*We run Claude Agent SDK jobs on short-lived workers, and a person approves risky actions whenever they get around to it.*

If you rely on the `canUseTool` callback, it does: a tool call that needs approval or an answer waits until that callback returns. When a user might take longer to respond than your process can reasonably stay running, use a different mechanism. Register a `PreToolUse` hook that returns the `defer` decision instead. The turn then ends with the `tool_deferred` stop reason. Once it does, the process can exit, and you can resume later from the persisted session, so no worker has to sit waiting for the person's reply.